Calling browser or computer members from code in the code execution sandbox is not possible on the Claude API: listing a code execution caller in the toolset's `allowed_callers` yields an `invalid_request_error`. Three more settings fail the same way on these client toolsets. Strict validation (`strict: true`) and sample inputs (`input_examples`) are refused on the entry, and `tool_choice` cannot single out the toolset or a member with type `tool`. The `tool_choice` types that work are `none`, `any` and `auto`.